Before approving a new tool, a procurement analyst at a university has to write a short inventory of what comes with it. The legal office has requested a Claude plugin, and he needs the list of its parts by exact name.

The marketplace listing for the Legal plugin shows six skills under "What's included":

- `brief` generates contextual briefings: a daily summary, topic research or incident response.
- `compliance-check` checks a proposed action, product feature or business initiative.
- `legal-response` answers common legal inquiries from configured templates, with escalation checks.
- `legal-risk-assessment` classifies risks using a severity-by-likelihood framework.
- `meeting-briefing` prepares briefings for meetings with legal relevance and tracks action items.
- `review-contract` reviews a contract against the organization's negotiation playbook.

His inventory should also record the listing's condition that all outputs be reviewed by licensed attorneys.